**If our self-hosted worker's key leaks, Anthropic can just kill it instantly, can't they?**

No. Anthropic cannot fast-revoke a leaked environment key. In Claude Managed Agents self-hosted sandboxes, where your own worker runs the agent's tools, custody and rotation of `ANTHROPIC_ENVIRONMENT_KEY` fall to you as the operator. That key (`sk-ant-oat01-...`) grants access to one environment's work queue.

Two practices follow. Keep the key in a secrets manager, and rotate it whenever it has been exposed. Environment keys are generated in the Console, on the environment's page, with "Generate environment key". Plan your incident response around doing the rotation yourself, since a quick revocation from Anthropic's side isn't available.